# Decision guide: which marketplace should a new Plugin go into?

Every Plugin lives in a plugin marketplace. When you call Create Plugin (`POST /v1/organizations/plugins`) in the Claude Plugins API, the optional `marketplace_id` form field decides which one.

**Can your organization use this API at all?** Only Claude Enterprise organizations can. It is closed to Claude Platform (Claude Console) organizations and to organizations with HIPAA readiness enabled.

**Do you have a specific marketplace in mind?** Pass its ID, which starts with the prefix `marketplace_`. The marketplace must be owned by the organization and must be a `manual` one, meaning that its Plugins are uploaded. A marketplace that synchronizes its Plugins from a repository does not qualify.

**Do you have no preference?** Omit `marketplace_id`. The Plugin then goes into the organization's library marketplace, which is an organization-owned `manual` marketplace created on first use.

**What can go wrong in each case?**

| Destination | Possible 409 | What to read |
|---|---|---|
| Any marketplace | `plugin_name_taken`: the `name` is already taken there | `details.plugin_id`, present when a Plugin holds the name |
| Library marketplace | `skill_name_taken`: a skill in the Plugin shares its name with an organization skill that this API does not list | `details.skill_name` |

A skill conflict has two remedies: rename the skill, or remove the organization skill in claude.ai.

**Should you add release notes?** That choice is independent of the marketplace. The optional `release_notes` field takes up to 5,000 characters, is stored with the version, and appears in the version's history in claude.ai.